**Reco connector: posture tools**

The Reco connector, which links Claude to a customer's Reco tenant by way of Reco's MCP (Model Context Protocol) server, lists five tools with "posture" in their names:

```
list_posture_issues
list_posture_checks
list_posture_entities
list_posture_issues_comments
list_posture_score_history
```

Posture issues are also one of the kinds of live security data that the connector's Claude marketplace listing says users can query in plain language.